A chief operating officer worries that every automation request will queue behind a busy development team, yet doubts that business staff can safely build their own. ABC Legal's CTO, Brandon Fuller, tested this directly, according to Anthropic's August 2026 customer story about the legal document delivery company. He gathered the 15-person steering committee, drawn from finance, marketing, operations and development, none of them software developers, and had them clone the company's agent repository and build Claude Managed Agents using Claude Code. The goal was to prove that non-developers could build production agents themselves, since routing every agent through the dev team would cap how fast the company could move. It was safe because the members were not writing software: they filled in configuration and a prompt, and Managed Agents supplied the runtime.